Refusal-fallback middleware is an interceptor included in the Anthropic SDK for requests that Claude declines. When a request sent through the beta Messages client (`client.beta.messages` in Python) ends with `stop_reason: "refusal"`, it automatically sends that request again to a fallback model. Two limits apply. It does nothing unless you register it. On a streaming request, it can pass the refusal to your code with no resend, even though a fallback model remains.